Three pieces of information about your observability platform go into an Admin API request that creates a destination for Claude API spans: the endpoint URL, the headers, and a content size in bytes that the platform can take. That size belongs in `traces.max_content_bytes`, which Java and PHP name `traces.maxContentBytes` and C# and Go name `Traces.MaxContentBytes`. Later work, such as listing, testing, changing, deleting, or attaching and detaching one workspace, goes through the other methods of the telemetry destinations API.